**Q: Parsing API responses. What kinds of resources can show up on a session's sandbox in Managed Agents for Bedrock?**

Four kinds. In the beta Claude Managed Agents API for Amazon Bedrock, a resource of a session's sandbox, as returned in API responses, has the type `BetaManagedAgentsBedrockSessionResource`, which is one of these:

- `BetaManagedAgentsBedrockMemoryStoreResource`
- `BetaManagedAgentsS3MountResource`
- `BetaManagedAgentsS3ObjectResource`
- `BetaManagedAgentsSandboxPathResource`

Only the memory store type has `Bedrock` in its name. Keep in mind that the list of sessions shows only memory stores among a session's resources, so retrieve the session by its `id` to see every resource in full.